**Practice questions with answers: choosing and using Claude Academy data**

Claude Academy is Anthropic's site of courses on using Claude. Its enrollments endpoint in the Admin API lists each member's record in each course.

**1. Which organization can call the endpoint?**
(a) Any organization; (b) a Claude Enterprise organization with HIPAA readiness enabled; (c) a Claude Enterprise organization without HIPAA readiness enabled.
*Answer: (c).* The endpoint is limited to Claude Enterprise, and enabling HIPAA readiness makes it unavailable.

**2. A director wants to look at the organization's report and has no developer. What fits?**
*Answer:* **Org reports** in Claude Academy, which shows the report with no code written.

**3. Name three jobs that call for the endpoint.**
*Answer:* Showing completed Claude Academy courses inside a learning management system, matching completed courses with the company's own list of teams or departments, and recognizing members who earn a badge. In each, the organization's own system uses the data on who took and who completed a course.

**4. A Java service congratulates badge earners. Which accessor does it read?**
*Answer:* `badgeIssuedAt()`. It corresponds to the `badge_issued_at` field, which reports whether the member got the course's badge and at what time. A C# or Go service reads `BadgeIssuedAt`, and a PHP one reads `badgeIssuedAt`.

**5. Can that service reuse the badge field to count finished courses?**
*Answer:* No. It should check that `status.type` is `completed`. Courses without badges exist, and badges can be revoked or deleted, so a badge count can differ from a completion count.